A developer budgeting input tokens for a Claude API request should count the samples attached to each tool. Three simple samples holding a few flat values come to roughly 300 tokens, at about 100 apiece. Samples with nested objects cost around 200 each, so three of those add roughly 600. The per-entry cost comes from the `input_examples` field of the tool definition, whose contents are included in the prompt next to the schema.